How much lead time does short-form marketing content need? Social media posts take 1-2 business days (draft, design, schedule), an email campaign takes 2-3 business days (copy, design, test, send), and a blog post takes 3-5 business days (research, draft, review, publish). These figures are the production timeline benchmarks given by campaign-plan, the skill behind the `/campaign-plan` command in the marketing plugin of Anthropic's anthropics/knowledge-work-plugins repository.